**Q: Since MYOB is a supported ledger in Anthropic's Small Business plugin, skills can pull my bank balance from it just as they would from Xero, can't they?**

Not from MYOB. According to the plugin's connector map, the MYOB connector holds P&L, AR and AP balances, sales totals and payment terms. It has no bank or cash balances, no vendor or payee detail, and no customer email addresses. A skill that needs any of those asks the owner or uses another source, and it says so. The map describes the Xero connector as holding P&L, bank transactions, bills, invoices, aged receivables and the organisation record, with attachments on bills and invoices visible.